# Paths and portability in Claude Code plugins

Claude Code plugins install in different locations, so they need a dependable way to refer to their own files. The plugin-structure skill, which Anthropic publishes in the plugin-dev plugin of its claude-plugins-official repository, assigns that job to the environment variable `${CLAUDE_PLUGIN_ROOT}`. Its first portability practice is to use the variable always and never to hardcode a path. A command that runs a bundled script looks like this:

```json
{
  "command": "bash ${CLAUDE_PLUGIN_ROOT}/scripts/run.sh"
}
```

Three further practices accompany it: testing on macOS, Linux and Windows, listing the tools and versions that the plugin requires, and writing portable bash or Python constructs instead of relying on system-specific features.

The same variable leads the skill's remedy for path resolution errors, which is to replace all hardcoded paths with it. The developer then verifies that paths in the manifest, `.claude-plugin/plugin.json`, are relative and begin with `./`, and that the referenced files exist where the paths point. A hook script, which runs as an event handler, can be tested with one line:

```bash
echo $CLAUDE_PLUGIN_ROOT
```

Paths also matter to auto-discovery, the mechanism by which Claude Code finds and loads a plugin's components. When it fails, the skill says to verify that custom paths in the manifest are correct and that component directories sit at the plugin root rather than inside `.claude-plugin/`. File names should be kebab-case with the correct extensions, and restarting Claude Code reloads the plugin configuration.